An IT administrator at a logistics firm, Tomasz, has been asked to build the server side of an integration that uses MCP (Model Context Protocol). So far he has copied fragments from colleagues without knowing where to learn the subject properly, and he wants lessons that concentrate on servers.

In Claude Academy, the course "Introduction to Model Context Protocol" devotes its second part to this subject under the title "Hands-on with MCP servers". Two lessons make up the part. "Defining tools with MCP" is listed first, and "The server inspector" follows it.

Tomasz finds both lessons in the course outline, directly after the Introduction part. He takes "Defining tools with MCP" and then moves on to "The server inspector". Once those two are done, the course continues with its third part, "Connecting with MCP clients".